Eight kinds of email series are on offer when a user of Anthropic's Marketing plugin, from the knowledge-work-plugins GitHub repository, wants a multi-email campaign drafted. Win-back, re-engagement and upgrade/upsell appear on the list, as do onboarding and lead nurture. Product launch, event follow-up and educational drip complete the set. These are the sequence types supported by the plugin's email-sequence skill.